**`enforcement_status` on a Claude API user profile came back as a string I've never seen. Cut the customer off to be safe?**

Handle it as `restricted`, not as `banned` and not as `unrestricted`. The field summarizes the open enforcement actions (restrictions or bans from Anthropic) on a user profile, and Anthropic can add values to it.

```python
known = {"unrestricted", "restricted", "banned"}
if status not in known:
    status = "restricted"
```

In this Python snippet, `status` is the `enforcement_status` value you read. `restricted` means at least one action is open and none is a ban. Under a restriction, some of the end customer's requests might still succeed, so run whatever logic you already have for that state.